**Why does the memory API have a redact operation at all? Editing or deleting the memory seems like enough.**

Editing and deleting leave history behind. A memory store in Claude Managed Agents (beta) records an immutable memory version for each mutation, and those versions belong to the store, so they outlast even a deleted memory. Redact is the tool for cleaning that history. It scrubs the content from one past version and keeps the audit trail, meaning the record of who did what and when.

The operation is designed for compliance workflows: removing leaked secrets, removing PII, and fulfilling user deletion requests. One restriction applies. The current head version of a live memory is off limits, so write a newer version or delete the memory before you redact the old one.